On a hospitality startup's team, Amara is wiring up a hotel-room voice concierge. She wants Claude's words to arrive piece by piece as they are written, yet she also needs the complete answer afterwards for the speech step.

The Anthropic Python SDK's `messages.stream` gives her both. The Claude Cookbook's ElevenLabs voice assistant notebook opens it in a `with` block, loops over `stream.text_stream`, and appends each piece to a string:

```python
claude_full_response = ""
with anthropic_client.messages.stream(
    model="claude-haiku-5-5",
    max_tokens=1000,
    output_config={"effort": "low"},
    messages=[{"role": "user", "content": transcription.text}],
) as stream:
    for text in stream.text_stream:
        claude_full_response += text
        print(text, end="", flush=True)
```

`anthropic_client` is an `anthropic.Anthropic` client, and `transcription.text` is the guest's transcribed speech. Each `text` is a fragment of the reply, and when the loop ends `claude_full_response` holds the whole thing.